**Per-channel breakdown and per-user rows for Claude Tag spend**

The per-channel breakdown is how spend is shown for Claude Tag, Claude working in a team's Slack channels; it is reported by channel, not by user. On an Enterprise plan, per-user rows are also available from the Analytics API's cost endpoint when grouped by `claude_tag_user_id`. If Slack channels are structured so that each maps to a team, the breakdown reads as a per-team report and per-channel limits act as team budgets.